**`parentID` on a SPIRE registration entry**

The `parentID` of a SPIRE registration entry affects which nodes the entry covers. An auto-generated agent ID like the one below, where `NODE_UID` stands for a node's UID, belongs to a single node. When a Kubernetes workload that federates with the Claude API needs cluster-wide registration, parent its entry to a node alias instead, which lets the entry match workloads on every node.

```text
-parentID spiffe://prod.example.com/spire/agent/k8s_psat/prod-cluster/NODE_UID
```